Sampling, log and progress notifications, and roots are three Model Context Protocol (MCP) topics that Claude Academy teaches in pairs of lessons. A lesson on the topic comes first, and a walkthrough dedicated to that same topic follows it: "Sampling walkthrough", "Notifications walkthrough", and "Roots walkthrough". A learner who wants these pairs will find them together under the heading "Core MCP features" in the course "Model Context Protocol: Advanced Topics".